Keiko, a budget owner at a game studio, asked a developer to add three details about a raised Claude spending cap to her report: an expiry time, the value it reverts to, and the related increase request.

The developer can look in the `auto_raise` object from the Claude API's beta Get Spend Limit endpoint, `GET /v1/organizations/spend_limits/{spend_limit_id}`, which retrieves a spend limit (a cap on metered spend for one scope and period). In the example response it reads:

```json
"auto_raise": {
  "expires_at": "2019-12-27T18:11:19.117Z",
  "reverts_to": {
    "amount": "50000",
    "type": "amount"
  },
  "spend_limit_increase_request_id": "spend_limit_increase_request_id"
}
```

Here `expires_at` is a timestamp, `reverts_to` is an object with `amount` and `type`, and `spend_limit_increase_request_id` is a string.